A freelance web developer, Amara, keeps a notes file of odd messages from her Claude Code sessions. Recent entries include `Connection closed while thinking` and `Connection lost while your computer was asleep`. She has been guessing at each one separately.

They share a home. The Claude Code error reference covers the following under Automatic retries:

- `Connection lost before a response was produced`
- `Connection closed while thinking`
- `Response stalled while thinking`
- `Connection lost while your computer was asleep`
- `The model's tool call could not be parsed (retry also failed).`

Amara can replace her notes with a pointer to that part of code.claude.com/docs/en/errors. She should compare the wording closely, because `Connection lost mid-response` looks alike but is listed under Server errors.